**When to use a skill in Claude**

Skills are the Claude customization to choose when you want Claude to follow your process for a task. A skill consists of written instructions, with scripts and reference files if you want them, and it has Claude do a task a particular way. Typical subjects for a skill are your release-note format, your contract checklist, and your weekly report.